**Where Claude Tag standing work posts**

Standing work in Claude Tag, made up of recurring jobs called routines, is visible to the channel. A job posts into the Slack channel it belongs to, or into another public channel that you name. Posting elsewhere has conditions: the target must be a public channel in the same workspace, the job's own channel must be public, and Claude must have been added to the target channel. When Claude posts a job's output in another channel, it labels the message with the channel it came from.